Claude Code, Anthropic's agentic coding tool, takes over tedious development chores. It writes tests for code that has none, fixes lint errors across a whole project, resolves merge conflicts, updates dependencies, and writes release notes. A chore can be handed over directly on the command line by passing the request, in quotes, to the `claude` command:

```bash
claude "write tests for the auth module, run them, and fix any failures"
```

This single request asks Claude Code to write the tests, execute them, and repair whatever fails.